**Q: I recall the NIH/FDA template in Anthropic's clinical-trial-protocol skill fixes a set number of days for reporting an unanticipated problem that's also a serious adverse event. What's the number?**

The general example timeline in Section 8.4.2 gives none. It has one line for unanticipated problems (UPs) that are serious adverse events (SAEs) and a separate line for any other UP, so the two can carry different deadlines. Both are reported to the Institutional Review Board (IRB) and to the Data Coordinating Center (DCC)/study sponsor, and both clocks start when the investigator becomes aware of the event or problem. In each line the limit is the placeholder `<insert timeline in accordance with policy>`, which the protocol writer fills in.